# Setting the merge opt-in for machines that sign in to the gateway

On a machine that signs in to a Claude apps gateway, deploying the parent-settings opt-in locally is not the last step. The gateway's remote managed settings take precedence over a macOS managed-preferences plist or a Windows HKLM policy, and either of those takes precedence over Claude Code's `managed-settings.json`. Since only the selected source is consulted for this opt-in, add it to the `cli` or `code` block of the gateway policy too, under the key `parentSettingsBehavior`.